# A Conversation at the Enterprise Frontier Safeguards Terms Screen

Two administrators at a company on Claude Platform are finishing setup in Anthropic's Verification Portal. Their application for Enterprise Frontier Safeguards (EFS), which is in beta, has been approved.

**Mara:** The prompts are done and the terms are on screen. Do I accept?

**Dev:** This is where we pause. Setup has two endings: accept the EFS terms, or finish without them and get only the data retention exemption. We follow whichever we settled on before starting.

**Mara:** We agreed that we want neither EFS nor Enterprise Data Controls right now. Remind me what the exemption does.

**Dev:** Our engineering organization already has Legacy zero data retention, or Legacy ZDR. The exemption lets it use supported Covered Models, the ones that require data retention, under Legacy ZDR. You marked it **Internal use** and HIPAA readiness is off, so it qualifies with or without the terms.

**Mara:** How do I leave without accepting?

**Dev:** Click **Finish without terms**. On a screen that lacks that button, click **Cancel**.

**Mara:** Won't **Cancel** throw away what I marked?

**Dev:** No. Both buttons retain the use that you set for each organization.

**Mara:** I also picked a new organization in the prompts, for the research team.

**Dev:** That one won't exist after either button. The portal usually creates a newly picked organization at the moment the terms are accepted, and neither **Finish without terms** nor **Cancel** creates it.

**Mara:** Are we shut out of EFS if we skip today?

**Dev:** We can still accept the terms later. Accepting is the step that we couldn't undo ourselves.